**Worked example: a deal team's diligence project in Hebbia**

This example follows a hypothetical investment team through a diligence project on Hebbia, a financial services AI platform powered by Claude. Each step uses a capability described in Hebbia's Claude Marketplace listing.

1. **Connect the firm's data.** The team begins with Hebbia's knowledge graph, which links structured and unstructured data: CRM, portfolio, financials, filings, and documents. The listing claims that Hebbia has the largest set of financial data integrations on the market.

2. **Analyze the material.** The deal involves a large number of documents. Hebbia's research, diligence, and analysis capability extracts, analyzes, and runs multi-step agents across thousands of documents and sources at once. Deal diligence is one of its stated uses, alongside company and market research and deep analysis. The team gets back a clear, sourced answer.

3. **Draft the deliverable.** A memo is needed for the committee. Hebbia's work product capability generates a first draft that follows the team's format and draws on the team's prior work. The same capability drafts pitches, models, reports, and decks.

4. **Check where each answer came from.** Before the committee meets, the team turns to the capability named "Sources and audit". The listing states that every answer traces to its exact source, so that the work holds up in front of clients and committees.